A product owner at a ticketing startup wants to know whether Claude could record new requirements and bugs in his team's testing system, and also look up past test runs and performance results. The tool list for TestChimp MCP in the Claude marketplace shows what is on offer. For adding items, it has `create-user-story`, `create-test-scenario` and `create-issue`. For looking things up, it lists `get-issue-details`, `fetch-execution-report`, `get-execution-history` and `get-api-operation-detail`. It also includes `compare-perf-to-baseline`, whose name points at his question about performance. The listing gives these as tool names, and they are part of a longer set that TestChimp MCP exposes once it is connected to a TestChimp project.